The `/security-review` command and the security review GitHub action, the two automated security review features of Claude Code, were both available when Anthropic announced them on August 6, 2025. Access extended to all Claude Code users. The command runs security analyses from the terminal, while the action reviews new pull requests on GitHub.